Lena contributes to a Model Context Protocol (MCP) SDK and has written her own helper that encodes a user's chosen spreadsheet and slots it into a tool call. She would prefer shared library code and a worked example over maintaining that helper alone.

The MCP File Uploads Working Group has such reference implementations in scope. They are SDK types and helpers for `FileInputDescriptor`, the descriptor by which a file input is declared, along with data URI encoding and a sample host flow. The sample flow is meant to demonstrate picker invocation (the host opening a file picker) and value substitution. These are planned deliverables tied to SEP-2356, a proposal in Draft status, so Lena should regard them as work in progress. The TypeScript SDK reference implementation is listed among the group's active work items.